# Worked Example: Group and Individual Limits in Claude Enterprise

An Owner of a Claude Enterprise organization on usage-based billing creates a group for ten analysts and sets a group spend limit of $200 a month. The dollar amounts here are illustrative.

**What the $200 means.** A group spend limit gives each member the same monthly limit, applied to each one separately. The ten analysts do not share $200. Each has $200, and one analyst's heavy month leaves the limits of the other nine unchanged.

**One analyst needs more.** Priya is notified as her spending nears $200. When she reaches it, she can request more through a spend limit increase request, which goes to the admin side, meaning the Owner or Primary Owner.

**The adjustment.** The Owner sets an individual spend limit of $400 for Priya. An individual limit is a monthly limit for one member and takes precedence over any group limit, so $400 now governs her usage while her colleagues remain at $200.

**Working outside the admin pages.** The Owner wants to connect this to the company's own tools and matches each need to an interface:

| Need | Interface |
|---|---|
| Individual spend limits and spend limit increase requests | Spend Limits API |
| Token usage and cost, by model and other dimensions | Usage and Cost Analytics API |
| Engagement, adoption and cost data | Analytics API |
| Claude Cowork events in an existing observability tool | OpenTelemetry |

The Owner cannot enable the Analytics API alone, because only the Primary Owner can turn it on and create the key. The Analytics API's usage and cost data is in beta.